**A gentler way to account for batches in scVI**

When batch correction in scvi-tools goes too far and erases biological signal (over-correction), a less aggressive setup can help. Rather than naming the batch column with `batch_key`, the user passes it as a categorical covariate while setting up the raw counts layer with `scvi.model.SCVI.setup_anndata(adata, layer="counts", ...)`. The claim that this option is milder comes from the troubleshooting guide in the scvi-tools skill of Anthropic's Bio-Research plugin, found in anthropics/knowledge-work-plugins, and the argument it uses is `categorical_covariate_keys=["batch"]`.